**Included Custom Audience** holds the MCP server's URL in the **Audience** mapper of each client scope, in a Keycloak realm for self-hosted Claude Managed Agents. There is one client scope per MCP server scope, carrying the same name as that scope, with **Include in token scope** turned on under **Settings**. Once configured, the client scope is added to the deployment's client as optional.